# Worked Example: Finding and Summarizing Contracts in Voltn with Claude

This example follows one user of the Voltn connector, which links Claude to the Voltn file sharing and collaboration platform. The capabilities described are those given in the connector's Claude marketplace listing.

**Step 1: Sign in.** The user authenticates with her own Voltn account through OAuth, the connector's authorization method. According to the listing, every action that follows runs with the permissions she already has in Voltn.

**Step 2: Search.** She asks for "the contracts updated last month", which is the listing's own sample request. The phrase pairs a subject with a date filter. The connector supports date filters and can match documents in three ways: on name, on full text or on meaning.

**Step 3: Read.** Suppose the results hold one Word file and one PDF. Both are formats that the connector lets Claude read and summarize, along with text documents, so she requests a summary of each.

**Step 4: Look back.** She then asks for a summary of an older draft of the Word file. Reading and summarizing extend to earlier versions of a file, so this request is also covered.

**Tools for this kind of work.** The listed tools for finding, browsing and reading include `search`, `browse_folder`, `list_roots` and `recent_files`; the path tools `resolve_path` and `get_path`; and `file_info`, `read_file`, `download_file` and `get_download_url`.